**Can I bring over the design systems I built in the old standalone Claude Design?**

That depends on your plan. On paid plans, you can move them from the Artifacts page in Claude, and Claude can then use them in any chat, including in Claude Code. The HIPAA-ready configuration works differently: there, design systems move only when an Owner or Primary Owner uses "Move everything." The Free plan doesn't include design systems in Claude, but Free users can download the ones they own.